Wallet data in the Polywhaler plugin for Claude describes the traders behind large prediction market trades. Claude can retrieve a trader's record, open and closed positions, and score history. The plugin also reports clusters, which are groups of wallets that appear to be one trader. Polywhaler's trade and Smart Money scores are algorithmic estimates from public trading activity and are not findings about any person.